# How Claude Managed Agents Came to Run in Customers' Own Environments: A Timeline

Claude Managed Agents is Anthropic's suite of composable APIs for building and deploying autonomous agents. It supplies what a long-running agent needs in production: the agent harness that calls Claude, the sandboxes where the agent's code runs, credential handling, and session history. Its hosting options grew in three stages.

**Stage 1: the hosted service.** Anthropic first launched Managed Agents on the Claude Platform, with Anthropic running the infrastructure on the customer's behalf.

**Stage 2: self-hosted sandboxes.** Some teams needed their code to remain in their own environment, and for them Anthropic added the option of hosting the sandbox themselves.

**Between stages 2 and 3.** By Anthropic's account, agents became more capable and took on more critical jobs, such as fixing broken builds, testing releases, triaging alerts, and working through bug backlogs. Such agents run unattended on a company's code and need access to its internal systems. For agents with that much access, some teams wanted the entire service in their own environment and not only the sandbox. The only way to get that was to build the platform themselves.

**Stage 3: self-hosting the whole service, November 12, 2026.** Anthropic announced self-hosted Claude Managed Agents in private beta. Developers can build agents that work directly in their company's code and internal systems, then run them in their own cloud or on-premise. Every part of the service moves into the customer's environment, including the harness, sandboxes, credentials, and session history. The customer operates the Managed Agents server, its database, and the workers on which agents run their shell and file tools. Organizations request access through their Anthropic account team.